The new Claude model is right there in the Amazon Bedrock model list, and the server is able to read that list. Even so, a developer at a veterinary scheduling service gets `model is not supported` when saving her appointment agent with it.

A naming mismatch can explain this. On a self-hosted Claude Managed Agents server with `inference.provider` set to `bedrock`, agents name models by Claude API ID and the server translates the ID. The save fails if Bedrock lists the model under another ID, so the server hasn't found it. One example is a model with no inference profile whose ID starts with the server's configured `model_id_prefix`.

She compares the model's inference profile IDs in Bedrock with her `model_id_prefix`. If none starts with it, the fix is to map the model ID, then restart the servers after changing the setting.